A customer problem reported in Slack is followed by Claude until the fix is verified and the reporter has been told, with a nudge whenever the thread falls quiet. Earlier in the process, Claude traces the root cause through the customer's own failing case, gives the reporter a plain-language explanation to relay, and drafts the reply to the customer, the fix, or both; a person reviews and sends them. This workflow, available in the monitoring channel or wherever someone asks, is ticket triage within the claude-tag-oncall plugin's `incident-investigate` skill.